When picking or configuring OAuth software to serve agents in Claude Managed Agents, look for two capabilities: access to an incoming JWT's header and claims, and support for RFC 7523 token requests that have no client authentication. Both are needed because Anthropic's form-encoded POST includes neither a client ID nor a secret. It sets `grant_type` to `urn:ietf:params:oauth:grant-type:jwt-bearer` and places the workload authorization grant (the agent's JWT, a beta feature by request) in the `assertion` parameter.